**Frontmatter fields that Claude Code plugin subagents don't support**

Plugin subagents, the subagents that come from installed Claude Code plugins, don't support three frontmatter fields: `hooks`, `mcpServers`, and `permissionMode`. The restriction exists for security reasons. Claude Code ignores those fields when it loads agents from a plugin. If you need any of the three, copy the agent file into `.claude/agents/` (current project) or `~/.claude/agents/` (all your projects).